# Decision guide: where to put a Claude Tag credential

A Claude Tag connector gives Claude its own credential for a tool so it can act there from Slack. Admins (the **Owner** role or the **Claude Tag Admin** permission) can set one up in several spots, and the choice determines which workspaces and channels can use it. A bundle, mentioned below, is a named set of access that Claude takes on wherever the set applies.

**One credential should serve several places.** Two setups work. You can add the connector to a bundle that holds nothing else and list each place under **Where it applies**. You can instead add it on the **Claude's connectors** tab, but a service's first credential there is on in every workspace and channel the moment it's saved. Choose its places under **Assign access** on the connector's page right afterward.

**An existing credential should go into a bundle.** This isn't possible. A connector added under a bundle's **What's in it** receives a new credential belonging to that bundle, and credentials from the **Claude's connectors** tab or from other bundles can't be selected.

**The credential must be narrowed before any channel can use it.** Add the connector to a new bundle, select **Edit** from the menu on its row under **What's in it**, restrict it by HTTP method or path, and add the bundle's places last.

**A single workspace or channel needs a different credential.** Begin at that place's page and look under **Connect new**, where the service shows **Connect a different** *service* **credential**. The new credential replaces one the place held itself. If the place had been inheriting the service from its workspace or from **Slack**, Claude uses the new credential there in place of the inherited one.